**Q: In anthropic-sdk-rust, I figured the way to catch a newly generated enum variant was an exhaustive `match` with no `_` arm, so the library stops compiling. Isn't that what they mean by a tripwire?**

No. The CLAUDE.md of the Anthropic SDK for Rust says: "A tripwire is a test that fails, never a build of the library that fails." Library code treats a generated variant, field or enum value that it doesn't name like an unknown one, using `_` or `..`.

Checking the lists of such members is left to tests. `src/helpers/tripwires/mod.rs` checks them, and a list that is private to its module is checked by a test named `tripwire_…` placed beside that list.